**64k and 128k output tokens in Claude Code**

The figure of 128k tokens became the upper bound on output for the Opus 4.6 and Sonnet 4.6 models in Claude Code on March 17, 2026. A lower figure, 64k tokens, became the default maximum output limit for Claude Opus 4.6 on the same day. Both numbers were increases over the earlier limits, and both shipped in Claude Code version 2.1.77.